**Design note: moving our Claude Desktop on 3P marketplace from Git to a hosted file**

**Goal.** Replace the `git` entry in `allowedPluginMarketplaces`, the managed-configuration key for plugin marketplaces, with a `url` entry, while keeping users' plugins installed.

**Hosting.** The new `marketplace.json` lists every plugin as an `archive`: a zip `url` and its `sha256`. Archives have to be on the manifest's origin, so we serve both from one host and open it on the firewall. The app sends a credential to that host only.

**Authentication.** We keep our token helper, the executable named in `credentialHelper` that prints an access token. On the Git entry the token was sent as the Git password for user `x-access-token`, the form GitHub, GitLab and Azure DevOps accept. On a `url` source it arrives as `Authorization: Bearer`, so the new host must accept that header.

**Delivery.** A `credentialHelper` value from a bootstrap server waits for the user's approval, except where machine-scoped device management set the server's address, and `trustBootstrapDelivery` overrides that default. An MDM profile, the local configuration file and the Enterprise Admin Console need no approval. We will ship the entry by MDM profile.

**Migration.** Changing `url`, `repo` or `path` counts as removing a marketplace and uninstalls what users installed from it, whereas changing `ref` does not. One change will therefore remove the old entry and add the new one with `expectedName` equal to the old manifest name, in matching case, and left set. Same-named plugins normally stay installed, with some exceptions.

```json
{
  "source": "url",
  "url": "https://plugins.example.com/marketplace.json",
  "expectedName": "Team-Tools",
  "credentialKind": "credentialHelper",
  "credentialHelper": "/usr/local/bin/marketplace-token"
}
```